**The `context` field on Claude document blocks**

`context` is an optional field on a `document` content block in the Claude Messages API. With citations enabled, it is a useful place for document metadata, written either as ordinary text or as stringified JSON (a JSON value serialized into a string). It suits this job because the neighboring `title` field is limited in length. The model sees `context` but does not cite from it.

```json
{
  "type": "document",
  "source": {"type": "text", "media_type": "text/plain", "data": "Plain text content..."},
  "title": "Document Title",
  "context": "{\"team\": \"support\", \"revision\": 3}",
  "citations": {"enabled": true}
}
```